Two Claude models can both advertise 1M tokens of context and still hold different amounts of prose. One may take in about 750k words and the other roughly 555k, a gap of around 195k words. The cause is the tokenizer: the larger figure describes models earlier than Claude Opus 4.7, and the smaller one describes the current tokenizer introduced with that model. A separate approximation equates 200k tokens with roughly 150k words.